An operations panel for a ferry-timetable service's agents has two buttons sketched for live runs: "Replace GitHub token" and "Switch repository". Only one of them can act on a session that is already running.

In Claude Managed Agents, a repository mounted as a `github_repository` resource stays attached for the lifetime of the session. Its token can be rotated in place, which covers the first button. In the TypeScript SDK:

```ts
await client.beta.sessions.resources.update(resource_id, {
  session_id,
  authorization_token,
});
```

Here `resource_id` is the resource's `id`, returned at session creation and by `resources.list()`, and `authorization_token` is the new GitHub Personal Access Token.

The set of mounted repositories cannot change on a running session. The second button has to call `client.beta.sessions.create` and start a new session whose `resources` array lists the repositories that are wanted.